An operations director at a large company finds that every department wants to start its own AI experiment, and he is torn between banning them and allowing everything. Cox Communications took a middle route, as Eric Pace, who leads its Center of Excellence for AI, explained in a Q&A with Anthropic dated June 25, 2026. Asked how Cox keeps the work from fragmenting into disconnected projects, Pace said it is a company of 15,000 colleagues full of ideas, so it puts those ideas through a funnel. Employees get latitude to build, but they build within the construct the company provides. Working inside that construct is what allows Cox to gate the use cases.